A museum network's kiosk-style admin screen refreshes its Claude Enterprise security results every few seconds. Soon those requests are rejected, although the team's other calls to the same API continue to work.

Two limits apply to the Compliance API Security posture endpoint (`GET /v1/compliance/organizations/{organization_id}/security_posture`). One is the rate limit shared across the Compliance API, and the other is this endpoint's own, lower limit. Using up either one produces a 429 with `error.type` `rate_limit_error`, and `error.message` says which limit was hit. That explains how this endpoint can refuse requests while the shared limit still has room.

On a 429, the screen's backend should wait for `retry-after` before it sends the request again. Logging `error.message` shows the developer whether to slow this particular refresh or to look at the total volume of Compliance API calls.